Before letting self-hosted Claude Managed Agents workers remove memories from a store, you may want to see which ones they would remove. One mode provides that preview: the checks of `"enabled"` mode still run, yet the result is a log entry instead of a deletion. Turn it on by setting the `EnvironmentWorker` option `memory_sync_deletions` to `"log_only"`, which in Go is `environments.MemorySyncDeletionsLogOnly`. Memory stores in self-hosted sandboxes are a beta feature.